**Before I spend an afternoon digging through my Zoom Video SDK app, are there a few fast checks that show where it's broken?**

The Zoom plugin in Anthropic's `knowledge-work-plugins` repository includes a Video SDK runbook with four quick probes for this. Start with the signature endpoint and confirm that it returns a valid JWT payload. Next, have two users join on the same `topic` and confirm that the join succeeds for both. Third, check that the audio and video start calls return success. Last, open the browser logs and confirm that they show no mixed-content or CORS blocking. The runbook intends its checks to be used before deep debugging.